**Catalog: the Agent Skills that Anthropic provides**

Anthropic supplies Agent Skills, modular packages of instructions, metadata, and optional resources, in two groups.

*Pre-built document Skills* are ready for immediate use. On the Claude API, list each Skill's `type` and `skill_id` in `container.skills` and include the code execution tool, whose container the Skills run in.

| `skill_id` | Format | Capabilities |
|---|---|---|
| `docx` | Word | Create documents, edit content, format text |
| `pdf` | PDF | Generate formatted PDF documents and reports |
| `pptx` | PowerPoint | Create presentations, edit slides, analyze presentation content |
| `xlsx` | Excel | Create spreadsheets, analyze data, generate reports with charts |

These four are offered on claude.ai, the Claude API, and some cloud platforms, but not in Claude Code.

*Open-source Skills* live in the skills repository at https://github.com/anthropics/skills. One of them is the Claude API skill, a package of current API reference material, SDK documentation, and best practices spanning eight programming languages. Claude Code includes it as a bundled Skill, and the repository offers it for installation.

*Trust.* Skills obtained from Anthropic are one of the two trusted categories, and Skills you wrote yourself are the other. Use Skills only from such sources. Because a Skill works through instructions and code, a malicious one can make Claude call tools or execute code in ways that do not match what it claims to do.

*Retention.* Zero data retention (ZDR) arrangements do not extend to Agent Skills. Anthropic's standard data retention policy governs both Skill definitions and the data from Skill execution.